**We tried AI-driven migrations last year and got nowhere. Did Block have better luck in 2025, or did things change later?**

By Block's account, things changed later. Bradley Axen, Head of AI Capabilities at Block, told Anthropic in October 2026 that company-wide migrations with AI had long been a dream and that in 2025 it rarely panned out. Before Claude Fable 5, he said, frontier models needed a particularly well-shaped problem in order to really shine. In 2026, AI became a major part of how Block runs all of its large-scale code migrations. For Block, a single migration might mean hundreds or thousands of individual pull requests, spread across multiple repos and millions of lines of code.